**Design note: an overnight report-analysis job in Java**

**Goal.** Each night, a Java service asks Claude the same set of questions about several thousand PDF reports. Results are needed by morning.

**Client library.** We use Anthropic's official Java SDK for the Claude API. It first appeared in alpha on December 17, 2024, moved to beta on January 31, 2025, and reached its first stable release on March 31, 2025. A sister team working in Go has an official SDK as well: the Go SDK was released in alpha on the same December date and became stable on May 22, 2025.

**Submission.** Nobody waits on individual answers, so the job goes through the Message Batches API. It handles large batches asynchronously for 50 percent of the standard cost. The feature started as a beta on October 8, 2024, and no beta header has been necessary since December 17, 2024.

**Repeated instructions.** Every request opens with the same long instructions, which makes them a candidate for prompt caching. Caching is supported within the Message Batches API, and an optimization on January 10, 2025 improved the cache hit rate there.

**Documents.** The reports mix paragraphs with figures. PDF support fits because Claude analyzes a PDF's visual content along with its text.

**Cleanup.** The Message Batches API has included a delete endpoint since December 19, 2024, and our housekeeping step will use it for batches we no longer need.